**After onboarding, what upkeep does EFS on Bedrock need? And how urgent is a broken KMS key?**

A broken key is urgent: you have 24 hours. For a platform offering Enterprise Frontier Safeguards (EFS) on Amazon Bedrock, an unavailable key or bucket has to be made accessible again inside that window. Past it, the end customers relying on that bucket and key can lose access to the models that EFS covers.

Two routine tasks go alongside that. Monitor the approval status of each end customer, and check new end customers against Anthropic's newest eligibility list, the list showing who qualifies for EFS.